**Our project notes live in a Slack canvas. Can I point Claude Tag at it?**

No. Claude Tag, Claude working in your Slack workspace, cannot read a Slack canvas. It can read the messages in the thread where you mention it and files you attach within its size limits, so get the content to it one of those ways. For example, copy the relevant notes out of the canvas and paste them into your message in the thread along with the task, such as `@Claude turn these project notes into a task list`.